**Q: Flexport plugin for Claude: which tools cover shipments?**

Two tools on the Flexport plugin's Claude marketplace listing have shipments in their names: `browse_shipments` and `track_shipment`. They match the listing's statement that the plugin helps users "track and browse shipments." The first name is plural and the second is singular. A third tool, `list_active_company_users`, is also included. These three are the only tools among the plugin's 16 whose names start with neither `network_search_` nor `rates_`; the other 13 are five network search tools and eight tools with the `rates_` prefix.